Three questions cover the review of a decoded SPIRE token (a JWT-SVID) for Workload Identity Federation with the Claude API. Does the issuer equal the OIDC Discovery Provider URL registered with Anthropic as the federation issuer? That value is in `iss`. Does the subject equal the workload's SPIFFE ID? That value is in `sub`. Is `https://api.anthropic.com` included in the audience? That value is in `aud`. A token exchange that then succeeds hands back an `access_token` with the prefix `sk-ant-oat01-`.